`tools/list` is the MCP (Model Context Protocol) call through which tools on the Zoom MCP servers are discovered, according to the tool reference in the Zoom plugin for Claude. No dedicated Zoom utility tool performs discovery. The reference treats the live `tools/list` response as authoritative for both the current tool list and the tool schemas, and it advises running the call again whenever someone needs to confirm whether the list has changed.